**`"Edit|Write"` matcher on a Claude Code `PostToolUse` hook**

The matcher `"Edit|Write"` makes a Claude Code hook fire only when Claude uses the `Edit` tool or the `Write` tool. Calls to `Bash`, `Read` or any other tool do not trigger it. In this settings block, a `PostToolUse` hook uses the matcher to run a formatter after file edits; the `...` stands for the arguments you give Prettier:

```json
{
  "hooks": {
    "PostToolUse": [
      {
        "matcher": "Edit|Write",
        "hooks": [
          { "type": "command", "command": "prettier --write ..." }
        ]
      }
    ]
  }
}
```